Monitoring a Claude Enterprise MCP tunnel takes both a recurring check and a set of alerts. The check examines the tunnel's certificate authorities (CAs) after setup and then on a schedule, because alerts shouldn't be the sole safeguard. The alerts watch for an archived tunnel (`tunnel_archived`), a token that was created (`tunnel_token_minted`) or revoked (`tunnel_token_revoked`), and a CA that was added (`tunnel_certificate_added`) or revoked (`tunnel_certificate_revoked`). All five are activities in the Compliance API, available when the organization has it turned on.